**Can I update my Claude Enterprise MCP tunnel on one Docker Compose host without downtime?**

*I only have one machine. Every config change seems to mean a pause. Any way around it?*

Yes, if your install meets four conditions on client capacity, Compose file contents and networking. Start a second Compose project, meaning a second set of the tunnel's containers under a different project name, from the same deployment directory. Stop the first project only after the second one is running and tested. The host keeps serving throughout.

The standard Docker Compose deploy behaves differently. It stops the tunnel client and creates the proxy and tunnel client containers again, so the host takes no new requests until the open calls end and the new tunnel client connects. That waiting period is the gap that the second project avoids.